Searching TomTom's location services from Claude is spread over several tools, not just one. Five have "search" in the name: `tomtom-fuzzy-search`, `tomtom-poi-search`, `tomtom-area-search`, `tomtom-ev-search` and `tomtom-search-along-route`. Two more, `tomtom-nearby` and `tomtom-poi-categories`, belong to the same group. The product that supplies this set is the TomTom Maps MCP Server in the Claude marketplace.